Birdwatchers post photos to a sightings app and would like a short caption drafted for each one. The app's Ruby developer has only ever seen example requests that point Claude at an uploaded PDF, and wonders how much changes when the upload is a picture.

One field changes. With the Files API in the Anthropic Ruby SDK (`client.files`, no beta header, SDK 1.64.0 or later), an uploaded image is referenced by a content block with `type: "image"` where a PDF would use `type: "document"`. The source keeps the same shape, `{ type: "file", file_id: file.id }`, where `file` is the object that `client.files.upload` returned for the photo.

```ruby
message = client.messages.create(
  model: :"claude-opus-5-6",
  max_tokens: 16000,
  messages: [{
    role: "user",
    content: [
      { type: "image", source: { type: "file", file_id: file.id } },
      { type: "text", text: "Write a one-line caption for this photo." }
    ]
  }]
)
```